A developer building a tabletop game master on the Claude API has frozen every request setting for the whole session, afraid that any tweak will discard his cached rulebook and story history. Players want to toggle how much reasoning they see and to request more care on tricky rulings.

Several changes keep the prompt cache intact for tools, the system prompt and messages alike:

- Changing the thinking `display` setting.
- Setting a value to its default.
- Appending per-message effort.
- Adding guidance to the latest user message.

He can map the visibility toggle to `display`. For a tricky ruling, he can append per-message effort or write the guidance into the newest player message. These differ from changes to `thinking.type`, `budget_tokens` or top-level effort, which he should plan for as though they invalidate the whole cache.